Watch the `expires` time in `ant auth status` if Claude Code runs Anthropic CLI (`ant`) commands for you with its Bash sandbox enabled. A call made inside the sandbox has no way to save a renewed login token, which can end in a fresh sign-in. After that time has passed, run one `ant` command outside the sandbox before any sandboxed call. Claude Code's `!` prefix does that, so the line to type is `! ant models list`.